Internal streaming in the Anthropic SDKs lets the SDK stream a Claude Messages API response behind the scenes and hand back one complete `Message` object. That object is identical to what `client.messages.create()` returns (`client.Messages.New()` in Go, `client.messages().create()` in Java and Rust, `client.Messages.Create()` in C#, `$client->messages->create()` in PHP). It suits code that has no need to process text as it arrives, and it helps most with large `max_tokens` values, for which the SDK requires streaming to avoid HTTP timeouts.